**Q: We operate our own SPIRE OIDC discovery provider. How should we schedule signing key rotation so Anthropic's Workload Identity Federation exchanges don't fail?**

Publish each new signing key in your JWKS (the public key set) at least 15 minutes before you start signing tokens with it, and leave the replaced key in place until the tokens it signed have expired. Anthropic caches the JWKS in `discovery` and `explicit_url` modes, and early publication avoids a failure window of up to 1 minute. Managed identity providers typically handle this themselves. Anyone running their own issuer should confirm that the rotation policy publishes keys ahead of first use. Besides SPIRE, that includes a self-managed Kubernetes cluster and an Okta custom authorization server with a configured rotation schedule.